An indie game developer, Rasmus, is prototyping a tool that writes dialogue variations for side characters. He is comparing Claude subscriptions and wants to know how much each would put toward programs he writes himself, apart from chatting.

On the Claude Ultra plan, the amount is $200 a month. Anthropic's October 7, 2026 changelog entry lists it directly: "Ultra gets $200 a month." This is API credit for the Claude Platform, meant for running one's own apps and agents, and it is twice the $100 a month that comes with Claude Max. If Rasmus chooses Ultra, he claims the $200 monthly credit by opening Settings > Billing and linking a Claude Console organization. No payment method needs to be added for him to run the dialogue tool on that credit.